A community garden's planting-advice bot declares support for Python 3.9, because the volunteer who wrote it used an older laptop. A new volunteer wants to bring its Claude client library up to the next major release and wonders whether the interpreter can stay.

It cannot. The `anthropic` Python SDK 1.x has a minimum Python version of 3.10, so a 3.9 floor has to be raised as part of the upgrade from 0.x. In `pyproject.toml` the declaration becomes:

```toml
requires-python = ">=3.10"
```

The old floor may be written in other places too. The volunteer searches the manifests, CI config, `tox.ini`, `noxfile.py`, `.python-version` and any `Dockerfile` for `requires-python`, `python_requires`, `python-version`, `py39` and `3.9`, then updates every hit that still points at Python 3.9.